Priya maintains a Rust service and gets the same approval question from Claude Code many times a day. She wants her own code to look at each tool call and approve or refuse it before the question reaches her.

A Claude Code mod can do this by handling `tool.check`, the event where Claude Code decides whether a tool call may run. A mod registers hooks, which are functions Claude Code runs when a named event happens, with `on(eventName, handler)`. A `tool.check` hook can answer with its own decision before the user is asked, or call `next(e)` to get Claude Code's decision and return it unchanged. A minimal JavaScript hook that changes nothing looks like this:

```javascript
on('tool.check', async ($, e, next) => {
  const decided = await next(e)
  return decided
})
```

Priya adds her conditions between those two lines and returns a different decision when one of them matches.